No Node.js, no npm and no locally running server are needed to manage Hostinger services from Claude Code. The reason is that Claude talks to an MCP (Model Context Protocol) server that belongs to Hostinger and runs remotely rather than on the user's computer. The marketplace plugin that sets up this link is called Hostinger Connector, and its listing sums the arrangement up as "nothing to install locally."